A veterinary-supply shop keeps its product catalogue as a PDF on the server and wants Claude to answer buyers' questions from it. The developer, working in TypeScript, needs to get the file onto Claude Platform and save a handle for it.

The Files API does this. The SDK's `toFile` helper wraps a read stream and sets the MIME type, and `client.files.upload` sends it.

```typescript
import Anthropic, { toFile } from "@anthropic-ai/sdk";
import fs from "fs";

const client = new Anthropic();

const uploaded = await client.files.upload({
  file: await toFile(fs.createReadStream("catalogue.pdf"), undefined, {
    type: "application/pdf",
  }),
});

console.log(uploaded.id, uploaded.size_bytes);
```

The returned `id` is the file ID that later Messages API requests pass as `file_id`, and `size_bytes` is the file's size in bytes. The call needs SDK 0.119.0 or later and no beta header.